# PUT or PATCH: comparing update methods in the Zoom Events API

Updating a resource in the Zoom Events API does not always use the same HTTP method. The endpoint inventory in the partner-built Zoom plugin for Claude (`skills/rest-api/references/events.md` in anthropics/knowledge-work-plugins) shows the split for session settings and ticketing. All paths below begin with `/zoom_events/events/{eventId}`.

| Resource | Path suffix | Read with GET | Write |
|---|---|---|---|
| Session interpreters | `/sessions/{sessionId}/interpreters` | `getSessionInterpreterList` | PUT `updateSessionInterpreters` |
| Session polls | `/sessions/{sessionId}/polls` | `getSessionPolls` | PUT `updateSessionPolls` |
| Event registration questions | `/questions` | `getRegistrationQuestionsForEvent` | PUT `updateRegistrationQuestionsForEvent` |
| Ticket type registration questions | `/ticket_types/{ticketTypeId}/questions` | `getRegistrationQuestionsForTicketType` | PUT `updateRegistrationQuestionsForTicketType` |
| Session livestream configuration | `/sessions/{sessionId}/livestream` | `getSessionLivestreamConfiguration` | PATCH `UpdateSessionLivestreamConfiguration` |

For interpreters and polls, the PUT operation is summarized as "Create or update", so a single call covers both cases. For the two question paths, the PUT operation is summarized as an update. The livestream configuration differs from the other two session settings in the table, since it is changed with PATCH.

A ticket type itself also takes PATCH, although its questions take PUT. On `/ticket_types/{ticketTypeId}`, PATCH runs `updateTicketType` and DELETE runs `deleteEventTicketType`. Creating one is a separate POST to `/ticket_types` (`createTicketType`), and GET on that collection path lists them (`getEventTicketTypes`). These four operations and the four question operations together make up the eight operations of the Ticket Types tag, which is why even the event-wide `/questions` path is filed there.